How long may a client keep a list of resources before asking again? In the Model Context Protocol (MCP) 2026-07-28 schema, the server suggests a duration in milliseconds, with semantics analogous to max-age in HTTP Cache-Control. Given a positive number, the client SHOULD regard the `resources/list` result as fresh for that span, counted from receipt. Given 0, the result SHOULD count as stale at once, and re-fetching on every use is allowed (MAY). This caching hint is the `ttlMs` field of `ListResourcesResult`.